# Design note: credentials for a Claude Code CI runner on Google Cloud

**Context.** Our developers use Claude Code under the Enterprise Admin Console with in-app Workforce Identity sign-in: they sign in at our identity provider, and Google Cloud exchanges the ID token for a Google Cloud token. A successful sign-in appears in `/status` on the **Google Cloud sign-in** row as `signed in` plus the identity provider's host. A sign-in name is added when the ID token has one of the claims `email`, `preferred_username`, `upn`, or `unique_name`. One CI runner must also run Claude Code unattended.

**Option 1: keep the runner signed in.** Someone runs `claude auth login` in the job's account roughly every three weeks. The account needs the in-app sign-in too, made with `/login`.

**Option 2: run without the sign-in.** We run `claude auth logout` in the account and supply a provider and managed settings on the computer.

**Constraint.** Claude Code relies on a refresh token to renew in-app Workforce Identity sign-in, as it does for Entra ID. We have **Omit offline_access** on and our identity provider returns no refresh token, so the in-app sign-in ends as soon as its token expires. Renewing every three weeks doesn't address that.

**Decision.** The runner gets its own credential, placed in managed settings that also name our organization. A computer whose managed settings lack the organization's ID ignores the console completely.

**Scope.** Managed settings belong beside the console only for needs that the console can't cover, and this credential is such a need. The organization's ID goes in `forceLoginOrgUUID`, which has the computer follow our console and refuse other organizations.